Helen holds the built-in **Admin** role in her media company's Claude Enterprise organization. A colleague asks her to get Claude helping with outages in Slack, but when she opens **Code** in claude.ai, the sidebar has no entry for it.

Nothing is broken. The feature is Claude Tag on-call, which puts Claude on call for incident response in Slack. On the Enterprise plan, only two kinds of member can open `claude.ai/oncall` and run setup: an Owner, or a Claude Tag admin, meaning a member whose custom role sets **Claude Tag Admin** to **Can manage**.

Other members don't see **On-call** in the **Code** sidebar and can't open setup. That includes members with the built-in **Admin** role, like Helen, and channel managers. An Owner or a Claude Tag admin has to run setup, unless Helen has a custom role with that setting.